**Worried PM here. Could changing Claude's prompt cache duration, or adding keep-alive requests, make the answers worse?**

Anthropic's testing didn't show that. The test workload was a small agent that triages bug reports, with pauses inserted ahead of some turns to imitate a person taking time to reply. Anthropic compared the cache durations and also measured keep-alive requests, meaning extra requests that stop the 5-minute cache from expiring. At every setting measured, accuracy remained within run-to-run noise.

What moved was cost, so choose between the 5-minute and 1-hour durations based on your gaps between requests and your model. These are internal, directional results and not guarantees, so measure on your own workload too.